**Error codes of Set Spend Limit**

Set Spend Limit, the Claude API's beta `POST /v1/organizations/spend_limits` method, has two error codes of its own: `sandbox_egress_restricted` and `spend_limits_admin_api_writes_not_enabled`. Each comes with HTTP status 403. The code appears in the response body as the value of `error.details.error_code`. Like any method of the Claude API, this one can also return the general HTTP errors.